Razor-thin margins are one of three pressures that, in Anthropic's account, weigh intensely on retail leaders. A second comes from Amazon and digital-native brands, which have been raising expectations for customer experience. The third comes from customers themselves, who want instant gratification along with personalized service. Anthropic makes this diagnosis under the heading "The AI imperative for retail: what separates leaders from laggards," the title of the foreword to "The enterprise AI transformation guide for retail."